**We want the same custom Skill in claude.ai, Claude Code, and our API app. Which one should I upload to so the others pick it up?**

None of them will pass it along, since custom Agent Skills do not sync across surfaces. You set the Skill up three times:

- **claude.ai:** upload it as a zip file, on a Pro, Max, Ultra, Team, or Enterprise plan with code execution enabled. This doesn't place it on the API.
- **Claude API:** upload it through the Skills API (`/v1/skills` endpoints). It won't be available on claude.ai as a result.
- **Claude Code:** put the Skill's directory in `~/.claude/skills/` or `.claude/skills/`. These Skills are filesystem-based and separate from the other two.

Ongoing management is also per surface, so a later edit has to be made for each copy.